A Windows game developer has trusted his project folder in Claude Code already, yet starting a background session there still fails with `Workspace not trusted`. He is sure he accepted the trust dialog, the prompt that asks whether Claude Code may treat a directory as trusted.

His installed version is the likely explanation. Before v2.1.286, on Windows, this message could appear in a directory that had already been trusted when its trust record had been saved with the path in a different letter case.

Updating Claude Code to v2.1.286 or later fixes this. If the error shows up on a newer version, the usual meaning applies: he runs `claude` in the named directory, accepts the trust dialog, and retries.